Picture a coding assistant that tells its user work is under way by printing Claude's summarized reasoning as it comes in. Moved to `claude-opus-5-6` or `claude-sonnet-5-6`, it has no such text to print until reasoning is finished. Anthropic's advice at the December 21, 2026 launch was to add a different progress indicator. The cause is the timing of thinking summaries, which arrive after the reasoning ends on Claude Opus 5.6 and Claude Sonnet 5.6.